**Delete Workspace Member (Claude API, beta)**

Delete Workspace Member is an endpoint in the Claude API's beta organization reference. It deletes a member of a workspace and is called with the DELETE method:

```
DELETE /v1/organizations/workspaces/{workspace_id}/members/{user_id}
```

Its path carries two placeholders: `{workspace_id}` for the ID of the workspace and `{user_id}` for the ID of the user. Among the five Workspace Members endpoints, it is the only one that uses DELETE.